Rosa leads marketing at a small software company. She's about to type "a launch brief" to Claude and hope the document comes back at the right length and aimed at the right readers.

In Claude Docs, the feature where Claude drafts a shareable document on screen, a fuller request gets further. A good one states three things: what the doc is for, who will read it, and what it should cover. Rosa could write:

"A two-page launch brief for our sales team covering pricing, timing, and the top three customer questions."

That sentence gives Claude the length, the audience, and the topics. If the content lives somewhere specific, she should also name the file or connected app Claude should use, for instance the pricing sheet in her connected Google Sheets.